Train scores climb nicely, yet the held-out cases have not moved. On seeing this pattern while iterating on a Claude API configuration against an eval, look at how cases were assigned to each side. A train set filled with the worst baseline performers produces exactly this result, since such cases rebound by chance and draw fixes aimed at the tail. The pattern is the symptom of a score-selected split; a split should be drawn at random.